The address `mcp.tryflume.ai` is the connection target of a component named Flume, one of two parts bundled in a Claude marketplace plugin. The other part is `flume-search`. Together these two make up what is included in the Flume plugin for Claude, which finds and prices ceramic and porcelain tile and vinyl flooring for projects in the US.